An emailed sign-in link is one way to trick a browser into logging in to the wrong account. During connector sign-up with Claude (beta), your authorization server should confirm that the account shown on the permission screen, where the person approves access, is the account logged in to that browser's session when the approval form comes in. A mismatch stops the flow: send the person to your login page, or redisplay the permission screen for whichever account is logged in. The comparison is possible because the form includes the displayed account's ID.